**Worked example: a first NDA review with Claude**

A lawyer trying Claude for the first time picks an NDA she negotiated recently. The choice is deliberate: her own redline already exists, so the result is easy to check. She opens the team's NDA playbook project, a Claude project whose files and instructions apply to each chat started in it, attaches the counterparty's draft to a new chat, and sends this:

```
Review the attached counterparty NDA against the playbook in this project.
Write the review as a doc the deal owner can ask questions in. Start it with
a recommendation: sign as is, sign with changes, or escalate.

For each playbook position, cite the clause by quoting it with its section
number, say whether the draft meets our position, and rate the risk high,
medium, or low. Where it deviates, give our fallback wording and one
plain-English line on what the clause means for the deal team.

Where no clause addresses a position, write "no clause found" and name the
sections you read. List what needs a lawyer's decision. End with your
sources and the assumptions you made.
```

Before showing the review to anyone, she checks it in three passes. First she locates every quoted clause in the draft and confirms its wording and section number. Next she searches the draft herself for each position marked "no clause found." Last she lays the findings beside her earlier redline. If any point is wrong, she tells Claude in the same chat and asks for a corrected review.

Claude's part here is the first read against the playbook. Whether to sign is the lawyer's call, and so is the position on anything the playbook does not address.